# Design note: what Spring AI manages in a Java MCP client

**Context.** The Java quickstart for building a Model Context Protocol (MCP) client is a demo resting on Spring AI MCP auto-configuration and boot starters. It uses protocol version 2025-11-25. This note records which work the starter does and where an application can step in.

**Clients come from properties.** The `brave-chatbot` example declares a synchronous client named `brave-search-client`, version 1.0.0, with a 20-second request timeout. Its stdio servers are listed in a classpath file, and the Claude API key comes from an environment variable that must be kept secure.

```yml
spring:
  ai:
    mcp:
      client:
        enabled: true
        name: brave-search-client
        version: 1.0.0
        type: SYNC
        request-timeout: 20s
        stdio:
          servers-configuration: classpath:/mcp-servers-config.json
        toolcallback:
          enabled: true
    anthropic:
      api-key: ${ANTHROPIC_API_KEY}
```

This `application.yml` activates `spring-ai-starter-mcp-client`, which produces one or more `McpClient` instances according to the server configuration.

**Work handled by the framework.** Client initialization and lifecycle management are automatic. The client integrates with Spring AI's tool execution framework. Multiple clients are supported, across two transport types: `STDIO` and Streamable HTTP.

**Extension point.** To customize the clients, define a bean of type `McpClientCustomizer<McpClient.SyncSpec>` or `McpClientCustomizer<McpClient.AsyncSpec>`.

**Alternative considered.** Sync and async MCP clients can also be created manually instead of through auto-configuration. The quickstart does not show this approach, and the MCP Java SDK Client documentation is the place to learn it.